**Briefing: AI Search & SERP by Automations.app**

AI Search & SERP is a plugin from Automations.app that is listed on the Claude marketplace. SERP stands for search engine results page. According to its listing, the plugin bundles 12 independent skills, and they cover AI search answer and SERP observations, query panels, citations, brand visibility, locale, volatility, competitor evidence, attribution and structured reporting.

Three of those skills settle what will be observed, with which queries and under which conditions.

*What is being looked at.* The `ai-search-surface-inventory` skill classifies AI search and answer surfaces, meaning the different forms in which search results and answers appear. It tells apart five of them: generated answers, ordinary snippets, cited sources, linked references and conversational follow-ups.

*Which queries are run.* A query panel is a set of search queries used for tracking. The `ai-search-query-panel` skill designs such a panel so that it is versioned and reproducible. The panel is meant to track whether an AI answer is present, which citations appear, and what traditional SERP observations show, across search intents.

*Under which conditions.* The `ai-search-localized-observation` skill plans controlled, repeated observations of search results or AI answers. Its plans span four kinds of setting: geography, language, device and personalization. The listing adds that the skill does this while respecting access limitations.

The verb in each description marks the skill's role: the surface inventory classifies, the query panel skill designs, and the localized observation skill plans.